**Code review: a Claude apps gateway telemetry block for Google Cloud**

A teammate proposes this `gateway.yaml` excerpt so that the Claude apps gateway relays Claude Code telemetry to Google Cloud with fixed labels:

```yaml
telemetry:
  forward_to:
    - url: https://telemetry.googleapis.com
  resource_attributes:
    Service.Name: claude
    identity.team: platform
    deployment.environment.name: prod eu
    canary: true
```

**Reserved names.** `Service.Name` is rejected because reserved names are reserved in any letter case. The list is `service.name`, `service.version`, `claude.deployment_mode`, `host.arch`, `os.type`, `os.version`, `wsl.version`, and everything starting with `user.`, `enduser.`, or `identity.`. That last prefix rules out `identity.team` too.

**Values.** `prod eu` contains a space. A value must be printable ASCII with no spaces and none of `, ; = \ " %`. The bare `true` needs quotes, as do `false` and numbers. A label that breaks a rule stops the gateway from starting, and the startup error names the label.

**Authentication.** The destination lacks `auth: { google: {} }`. That field requires Claude Code v2.1.284 or later on the gateway server, plus Application Default Credentials there whose account holds the roles Google's Telemetry API needs, such as `roles/telemetry.writer`.

**Missing labels.** Google requires a location and an instance for metrics, so `cloud.region`, `service.instance.id`, and `gcp.project_id` belong under `resource_attributes`.

The corrected block, with example values:

```yaml
telemetry:
  forward_to:
    - url: https://telemetry.googleapis.com
      auth: { google: {} }
  resource_attributes:
    service.namespace: claude
    deployment.environment.name: prod-eu
    canary: "true"
    cloud.region: europe-west1
    service.instance.id: gateway-a
    gcp.project_id: example-project
```